**We're moving our Claude calls over to Amazon Bedrock. I can keep authenticating with `ANTHROPIC_API_KEY`, correct?**

No. `ANTHROPIC_API_KEY` belongs to the standard Claude API and is not the authentication method for Amazon Bedrock. Accessing Claude models through Bedrock requires AWS credentials, which you can supply in either of two ways: provide the credentials directly, or rely on AWS credential providers.

This mix-up appeared in the recorded evaluation of the Claude Cookbook's retrieval augmented generation guide, published July 2, 2024. A generated answer to a Bedrock authentication question described using `ANTHROPIC_API_KEY`, and the Claude 3.5 Sonnet judge marked it incorrect, calling the two approaches fundamentally different. Plan for AWS credentials as part of your migration.